While bringing a support channel under Terraform, a developer at a smart-thermostat maker lists everything that might be wiped. She knows that omitted Claude settings can vanish and worries about the channel's reply mode, which the support team chose long ago.

That one is safe. For Claude Tag, a beta available only to Claude Enterprise organizations, the `anthropics/anthropic` provider clears five settings when they are left out: `enabled`, `instructions`, `model`, `environment_id` and `guest_policy`. A channel's reply mode, `reply_mode`, is not on that list, and it keeps its value when the configuration omits it.

She can write the `anthropic_beta_claude_tag_slack_channel` resource without `reply_mode`, and the existing mode remains. The five listed settings need more care, because a cleared value is replaced by the inherited one and can't be recovered.